An order-tracking bot for a furniture shop fetches a shipment when Claude asks, then starts a brand-new conversation containing only the tracking data. Its developer needs a way to continue the original exchange, which may take several lookups.

The manual client-tool loop on the Claude API does this whenever `stop_reason` is `tool_use`:

1. Execute the tool named in each `tool_use` block, using that block's `input`.
2. Build a new request that retains the earlier messages and appends the response's `content`, unmodified, as an `assistant` message.
3. Follow it with a `user` message holding the `tool_result` blocks, which carry the tools' output.
4. Send it with the same `tools` that the first request had.

Claude continues its response from those results. If the new response again stops with `tool_use`, the bot goes through the steps once more.